Given the string "The grass is green. The sky is blue." as a document, how does the Claude API say where a supporting passage lies? It first divides the string into sentences. When Claude then cites one of them, the reference reports positions of characters within the text, and position 0 is the opening "T". No page numbers or block numbers are involved for this kind of input. That 0-indexed character index range is what the citations feature returns for a plain text document.